Greetings, test messages, single-word exchanges, and pure chitchat were left out of the sample when Anthropic measured AI collaboration skills on Claude.ai in its February 2026 report. Only substantive conversations, in which the user and Claude went back and forth multiple times, were kept for analysis. A screener did this filtering for the study, which is named the AI Fluency Index.